**I figured `_browser_state` only runs after actions that succeed, so I return just the tabs that changed. Correct?**

Both assumptions need fixing. In the beta browser toolset of the Anthropic Python and TypeScript SDKs, the SDK calls your driver's `_browser_state` (`browserState` in TypeScript) after each call that returns a result, and that includes refused calls and failed ones.

The report must list every open tab, changed or not. What changed since the previous report goes in `state_changes`:

- Tabs that were opened, and download events
- One `BetaNavigationRefused` for each navigation that your request hook blocked
- One `BetaDialogDismissed` for each native dialog that your driver dismissed